Someone looking for a way to link Claude to a particular tool can check one list for both cloud and local options. That list covers web connectors, which reach cloud services such as Slack or Linear, and also desktop extensions, which run on the user's computer via the Claude Desktop app. It supports search, along with filtering by type or category. Anthropic maintains it, and it is known as the connectors directory.